Amazon Bedrock AgentCore Gateway is the route by which a Claude Managed Agents agent on Amazon Bedrock can reach AWS's Web Search Tool. The route matters because `web_search`, the search tool built into the agent toolset, is not available on Amazon Bedrock. It is named as an option for web search only; the built-in `web_fetch` tool is also unavailable on that platform. Managed Agents is in beta on Amazon Bedrock.